**Q: The SDK helper didn't throw, so I figured the result was fine, but `parsed_output` is empty. Why?**

The absence of an exception doesn't prove that the output is usable. Claude models later than Claude 5.5 can stop with `schema_enforcement_failed` when a structured outputs response doesn't match your schema. If `content` then holds no `text` block, the SDK helpers set `parsed_output` to `None` in Python and `null` in TypeScript. Check the stop reason before you read that field.

Stream helpers in those two SDKs have a related trap at this stop reason. The final message can end with a `tool_use` block whose `input` is incomplete. Read a strict tool's input only when `stop_reason` is `tool_use`.